The employment-legal plugin's cold-start-interview skill, found in Anthropic's claude-for-legal repository, follows the practice-setting answer with a request for an existing document. If the user's team has a shared escalation matrix or delegation-of-authority policy set at the team or department level, Claude asks them to paste it or link it. Claude tells the user it will treat that document as the baseline and will ask about their personal overrides separately.